**Cutting long thinking blocks and exploratory tool calls**

If a Claude API agent's token spend comes from lengthy thinking blocks or from many exploratory tool calls, the cost lies in reasoning. Lowering `max_tokens` does not address it well, since that parameter merely cuts output off at a limit the model does not know about. Prompting for an exact format is the fix for visible response length. For reducing the reasoning itself, the control to use is effort.